The installer log on the main server shows success, and a technician at a regional bus operator is ready to close the ticket. Three more servers were added from that machine to carry Claude's route-planning lookups, and nobody has touched them.

The correction isn't complete yet. On a Docker Compose install of a Claude Enterprise MCP tunnel with a server certificate that the setup component issues, three steps follow the setup rerun, in order. First, apply the change on the first host. Second, on each host added from it, correct `TUNNEL_DOMAIN` or `TUNNEL_ID` in `.env` and, for a new ID, store a connect token. Third, copy the new certificate to those hosts, which applies the change there. The technician then tests the tunnel with a tool call. A research preview tunnel follows this sequence only on release 3.0.0 or later.